**Send first or stream first?**

*I send my message, then open the event stream, and I miss parts of the reply.*

Reverse the order. A Claude Managed Agents session stream carries only events that occur after you open it. Open the stream, send from inside the `with` block, then read. In Python:

```python
import os

from anthropic import Anthropic

client = Anthropic()
session_id = os.environ["SESSION_ID"]

with client.beta.sessions.events.stream(session_id) as stream:
    client.beta.sessions.events.send(
        session_id,
        events=[
            {
                "type": "user.message",
                "content": [{"type": "text", "text": "Summarize your work."}],
            },
        ],
    )

    for event in stream:
        match event.type:
            case "agent.message":
                for block in event.content:
                    if block.type == "text":
                        print(block.text, end="")
            case "session.status_idle":
                if event.stop_reason.type != "requires_action":
                    break
            case "session.status_terminated":
                break
```

The reply arrives as text blocks in `agent.message` events. Run this once the session is idle.